A user who disputes a clock mismatch between two plant systems should get a plain statement with no argument attached. In the worked example, an MES export runs an hour ahead of NetSuite for one work order completion. The suggested reply says that both timezone declarations were recorded as given, that the skew was flagged so any correlation of the two systems will report the alignment as unverified, and that IT should check the MES server clock. This is how the `onboarding` skill of the Claude for Manufacturing plugin directs Claude to respond.